A customer of a gardening advice chatbot disputes what the bot said about pruning roses. The bot calls the Claude API with an API key, and its developer goes through the organization's event history looking for the exact wording.

The wording is not there. The Compliance API Activity Feed records resource events, such as authentication, file uploads, and administrative actions, and it leaves out prompt and response text. Other Compliance API endpoints do not help in this case: Claude Console workloads and Claude API workloads authenticated with an API key expose no message content. The one exception is flagged messages that the Safety Cases API returns.

The chat, message, and file endpoints serve Claude Enterprise content only. To settle disputes like this one, the chatbot has to keep its own record of the conversations that it handles.